An engineer leaves a project, an administrator removes that engineer's Google Cloud access, and the agent job the engineer set up still fires on its cron schedule. That is the expected behavior of a Claude Managed Agents (beta) scheduled deployment on Claude Models on Google Cloud (Anthropic managed). To halt it, pause or archive the deployment, with either of these Python SDK calls:

```python
client.beta.deployments.pause(deployment.id)
```

```python
client.beta.deployments.archive(deployment.id)
```